**When Microsoft 365 data passes through Anthropic's infrastructure**

In a Claude Desktop deployment on third-party inference, Microsoft 365 data can travel through Anthropic's US-based infrastructure on its way to the user's device, without Anthropic collecting or storing it. This happens when an Anthropic-hosted service sits between the desktop app and Microsoft 365 and makes the calls to Microsoft. The organization's inference provider also receives the content Claude reads, because that content joins the conversation. This path belongs to the remote Microsoft 365 connector, one of the two connectors available alongside the local one.